**The Okta Admin Console menus I see don't line up with the walkthrough I'm following for Claude API federation. What am I actually trying to create?**

The goal is a new app integration of type **API Services**, Okta's OIDC machine-to-machine service app. That service application is your workload's Okta identity in Workload Identity Federation: it requests access tokens through the `client_credentials` grant, and the workload exchanges them with Anthropic for short-lived access tokens.

A mismatch in menus is expected, because the exact navigation depends on your Okta org configuration and admin console version. Whichever route gets you there, write down the **Client ID** that Okta generates. Okta places it in the `sub` claim of the app's access tokens, and the Anthropic federation rule can match on it.